The custom-connector skill in Anthropic's Claude for Manufacturing plugin gives Claude rules for using its access ladder, a ranked list of seven ways to connect to a plant's system. Claude is told to work down the ladder in order and to stop at the highest rung that works. It must then tell the customer what they gave up by not being one rung higher, and it must never skip a rung without saying why. The skill's warning is that "we built a custom API wrapper" is the wrong answer when a vendor MCP server existed and nobody looked.